Diversion is a plugin listed in the Claude marketplace. It links Claude Code conversations to commits, both in Diversion itself and in Git repositories that are synced to it, so that a user can ask why a particular change was made. According to its marketplace listing, the plugin requires dv.